`--on-work` changes which flags `ant beta:worker poll` honors in self-hosted Claude Managed Agents (beta). When the flag hands each work item to your script, the poller ignores `--max-idle` (the wait on an idle session) and `--max-concurrent-calls` (the number of simultaneous tool calls in a session). Put both flags on the `ant beta:worker run` command that your script starts:

```bash
# The command started by the --on-work script
ant beta:worker run --max-idle 120s --max-concurrent-calls 4
```